**Finishing the removal of Claude Desktop's programs from a remote machine**

Once a user's Claude Code processes, `server` helper processes and leftover background programs have been ended on a Linux or macOS remote machine, the files that Claude Desktop installed for SSH sessions are still on disk. Clearing them doesn't cover Claude Code's own data, such as session transcripts, which is kept in `~/.claude/` and has its own removal step. To take away the installed programs for that user, delete the folder `~/.claude/remote/`.